**Q: I'm new to this and staring at the results of `anthropic_federation_rules`. How do I tell which rule is which, and whose tokens each one trusts?**

Three fields describe the rule itself in this Anthropic Terraform provider data source. `id` is the tagged ID of the federation rule, `name` is a slug identifier chosen by an admin, and `description` is optional free text.

Two more fields describe the issuer. `issuer_id` is the tagged ID of the issuer whose tokens the rule accepts, and `issuer_name` is that issuer's display name at read time. All five are read-only Strings on each entry in `items`.

```hcl
data "anthropic_federation_rules" "all" {}

output "issuer_by_rule" {
  value = { for r in data.anthropic_federation_rules.all.items : r.id => r.issuer_name }
}
```